**Q: It's a small vendor deal, well under my approval limit, though it has unlimited liability. Since the value is low, escalation-flagger should let me approve it myself, shouldn't it?**

Probably not. The escalation-flagger skill in Anthropic's commercial-legal plugin (anthropics/claude-for-legal) recognizes automatic escalation triggers, which are items that escalate regardless of the contract's dollar value. The typical ones it lists are unlimited liability, IP assignment, and anything on the playbook's "never accept" lists.

If unlimited liability is among the triggers in your team's practice profile, the low value makes no difference. The skill checks for triggers first and has Claude route the issue to the person named for that trigger.